**The Data retention page and your EFS bucket**

The Data retention page of a Claude Platform workspace, in the Claude Console, is where you direct Transcripts and Safety Cases to a customer-owned bucket for Enterprise Frontier Safeguards (EFS, in beta). Select one and the same bucket under **Safety Case and Transcript storage** and under **Sealed Safety Data storage**. A different bucket might not receive the files, even when the save succeeds. If the **Enterprise Frontier Safeguards** card is selected and **Safety Case and Transcript storage** doesn't appear, contact your Anthropic account team.